**Capabilities page: the MCP connector toggle**

The Capabilities page of the Claude Console (https://platform.claude.com/settings/capabilities) holds **Allow access to the MCP connector**, which an organization admin can switch off. It governs the beta feature that links the Messages API to remote Model Context Protocol (MCP) servers. Its default state is on. After an admin changes it, up to an hour can pass before the change applies. Only the Claude API, Claude Platform on AWS, and Claude Models on Google Cloud (Anthropic managed) offer the setting.